**Riding out capacity errors in unattended Claude Code sessions**

A Claude Code session that nobody is watching may need to outlast `429` and `529` capacity errors beyond what `CLAUDE_CODE_MAX_RETRIES` allows. Starting with v2.1.186, Claude Code continues those retries past that limit if `CLAUDE_CODE_RETRY_WATCHDOG` is set to `1`. Two conditions can still stop them: a spend limit, or usage credits that have run out. A related variable, `CLAUDE_CODE_RETRY_WATCHDOG_MAX_WAIT_MS` (v2.1.295 or later), bounds the wait per API request.